Knowing how a method behaves in the native Zoom Meeting SDK does not always tell a developer how the Unreal wrappers behave. Certain wrapper methods have been modified relative to native SDK behavior, and others are newly introduced in the wrappers. This caution is one of two wrapper-specific risks named in the Unreal lifecycle workflow document of the Zoom plugin's Meeting SDK skill.